# Design note: old credentials during an MCP tunnel token replacement

Replacing a connect token on a Claude Enterprise MCP tunnel involves two tokens that are active together for a while. The connect token is what the tunnel client reads at startup, and the old one changes role when an Owner revokes it.

**Before revocation, the old token is the fallback.** Revoking a token disconnects any install of the tunnel stack that uses it, so the old token stays active until every install has moved off it. On Docker Compose this matters when the second tunnel client, which is started briefly to take over with the new token, fails. The original client continues to serve, but a restart makes it read whatever `data/connect-token` holds, which by then is the new token. An operator who can't fix the failure right away writes the old token back to that file, with the same command that stored the new one. Because storing the new token replaces the file's contents, the secrets manager must hold the old token until it is revoked.

**After revocation, the old token is something to clean up.** On Helm, the value `tunnel.connectTokenSecret` names the Kubernetes Secret holding the token. An earlier revision may still name an old Secret, and the install should not be rolled back to such a revision. The same holds for Argo CD and `kubectl apply` installs. Each cluster where a new Secret was created also has the old Secret left over, and the operator deletes it using the name recorded when the value was changed.